**Body access turns from attributes into method calls**

Reading the body of a raw Claude API response used attributes on 0.x of the `anthropic` Python SDK. On 1.x it uses methods everywhere: `.read()` in place of `.content` and `.text()` in place of `.text`. Async code must also await those two methods, plus `json()` and `parse()`, and any `LegacyAPIResponse` type annotation needs replacing. The call sites to review are the ones that go through `.with_raw_response`.

```python
# resp comes from an async .with_raw_response call
body = await resp.read()
parsed = await resp.parse()
```